**How to record thinking tokens from a streamed Claude API response in Python**

Thinking tokens are the output tokens that Claude spends reasoning before its answer. These steps capture them when the response is streamed.

**1. Wait for the end of the stream.** The `output_tokens_details` object comes in the final `message_delta` event and in no other. Code that looks for it in earlier events finds nothing.

**2. Read both counts.** The usage has this shape:

```json
{
  "usage": {
    "input_tokens": 64,
    "output_tokens": 505,
    "output_tokens_details": {
      "thinking_tokens": 163
    }
  }
}
```

**3. Subtract, never add.** Here 505 output tokens were billed and 163 of them were thinking. Summing the two numbers would count the thinking twice.

```python
def split_output(usage: dict) -> dict:
    billed = usage["output_tokens"]
    thinking = usage["output_tokens_details"]["thinking_tokens"]
    return {"billed": billed, "thinking": thinking, "rest": billed - thinking}
```

For the usage above, `rest` is 342.

**4. Log other model calls separately.** A compaction summary, an advisor call, or an attempt made before a server-side fallback appears as an entry in `usage.iterations`. Both counts in step 2 leave these out. The entries report no thinking figure, so `split_output` should not be applied to them.

**5. Compare the billed count with `max_tokens`.** That parameter is a hard ceiling on thinking plus text for one request, and a value that is too low cuts the answer short. In a tool loop the ceiling applies to each request individually, so record one row per request. A task budget can tell Claude how many tokens the entire agent loop has, but it serves as a target and enforces no cap.